**Briefing: Questions and Answers on the Dealpuffin Plugin**

*What is Dealpuffin?*
It is a plugin that can be added to Claude from the Claude marketplace. The listing presents it as a coupon marketplace for SaaS (software as a service) products, aimed at early adopters.

*What does it do for someone who wants a discount?*
The listing's wording is that Dealpuffin "helps Claude find and claim real SaaS promo codes." A promo code is a code that applies a discount to a purchase. The claim covers two actions, locating a code and then claiming it.

*How does Claude reach the service?*
Two parts are named: the Dealpuffin skill and a remote MCP server. MCP, the Model Context Protocol, is the standard that lets Claude call tools hosted by an outside service.

*Can founders bring in coupons from their billing systems?*
According to the listing, they can sync billing coupons. The providers it names for this are Stripe, Paddle and Polar.

*How many tools does the plugin have, and what are they called?*
There are 14 on the listing. Arranged by the verb that opens each name, they are:

- **connect:** `connect_coupon_provider`, `connect_proof_point`
- **create:** `create_review`
- **get:** `get_product`
- **list:** `list_categories`, `list_my_coupons`, `list_wishes`
- **publish:** `publish_coupon`
- **reveal:** `reveal_offer`
- **search:** `search_offers`
- **submit:** `submit_feedback`, `submit_product`
- **update:** `update_product`, `update_proof_config`

Three tool names begin with `list`, which is the most common opening verb. The verbs `connect`, `submit` and `update` each start two names, and the remaining five verbs each start one.